Before her editors paste manuscript notes into the publishing house's new Claude Team account, Priya wants to know one thing: on what terms, and for what purpose, does Anthropic handle that text once it is submitted?

Claude for Work, the name covering the Team and Enterprise plans, sets two limits. Anthropic is the Processor, meaning it handles Users' data on the customer's behalf, and in that role it processes the data only as the customer instructs and in order to provide the Claude service. The instructions come from the publishing house, which is the Controller of its editors' submissions under the Commercial Terms of Service. Priya can tell her editors that their notes are processed on the company's instruction so that Claude can serve them. An editor's personal Claude Pro account is a consumer product and falls outside this description.